Same `sub` as before, yet no `auth_time`, `amr`, `email_verified`, or `nonce`: an app that signs people in with Claude sees this shorter set of claims on one kind of token. It is the ID token returned by a refresh, which arrives only when `openid` is among that refresh's scopes. The absent claims are expected, and the app should not look for a `nonce` to compare. Signing in with Claude is prerelease Beta Service software, so this behavior might change during the beta.